**Message bus and shared state compared**

Anthropic's April 10, 2026 post "Multi-agent coordination patterns: Five approaches and when to use them" treats message bus and shared state as two patterns that both support complex multi-agent coordination. In a message bus, agents publish events and subscribe to topics, and a router delivers matching messages. In shared state, agents read from and write to a persistent store, such as a database, file system or document, with no central coordinator. The question that separates them, according to the post, is whether work flows as discrete events or accumulates into a shared knowledge base.

| | Message bus | Shared state |
|---|---|---|
| Shape of the work | Discrete events | A knowledge base that accumulates |
| Choose it when | Agents react to events in a pipeline | Agents build on accumulated findings over time |
| Illustrative system | Security operations | Research synthesis |
| Control | A router decides where events go | Decentralized |

The security operations example handles alerts stage by stage, and each event triggers the next. Anthropic describes the message bus as efficient at routing events to capable agents. The research synthesis example gathers knowledge continuously: its agents come back to the store again and again, see what the others have discovered and adjust their own investigations.

Control also differs between the two. A message bus keeps one central component, the router, while shared state has none. For that reason the post says that shared state eliminates single points of failure more completely, if that is a priority for the team.